"Write me a trial protocol" was all a clinical scientist typed on her first attempt, and she then realized that she had given Claude nothing specific to work with.

A prompt for drafting a clinical trial protocol with Claude should name three things: the drug, the condition and the planned primary endpoint. With the sample Clinical Trial Protocol skill added and her files attached, she can open like this, replacing the brackets with her own details:

```
Use the Clinical Trial Protocol skill to draft a Phase 2 protocol for [drug] in [condition] from the attached files. Follow our template and save the draft as a Word document.

Our planned primary endpoint is [endpoint].
```

The prompt also sets the phase, points Claude to the company template, and specifies a Word document as the output. The skill needs code execution and web search.